# Migration note: rechecking effort when moving from Claude Opus 5 to Claude Opus 5.5

Our coding agent is moving from Claude Opus 5 to Claude Opus 5.5, and its effort level, the per-request setting that trades cost for intelligence, needs a fresh decision. This note records what Anthropic's SWE-bench Pro measurements can tell us.

**Evidence for the new model.** The default effort of Claude Opus 5.5 is `medium`. Taking `high` as the reference point:

* `medium` scored about 2.5 points lower and cost about 70% as much per task.
* `low` scored about 8 points lower and cost about a third as much.

Anthropic computed these ratios from unrounded costs, so dividing rounded dollar figures may give slightly different values.

**Evidence for the old model.** All Claude Opus 5 runs date from August 4, 2026. Two runs at its default effort are averaged, and `low` has a single run. They used a cap of 16,384 tokens per turn, and the Claude Opus 5.5 runs of September 19 to 20, 2026, kept the same cap.

**Limits on the evidence.** The problems are a subset of 482, picked because they work with Anthropic's evaluation harness. Claude Opus 5.5 ran a benchmark version whose grading containers reach only internal package mirrors. That version drops one problem whose test needs a live website, and the reference solution fails on three more, so its comparisons use 478 problems, as do the Claude Sonnet 5.5 figures. Neither the public leaderboard nor the Claude Opus 5.5 system card is a valid cross-check; the system card's runs were at `max` effort on a different problem set.

**Plan.** We will run our own tickets on Claude Opus 5.5 at `low`, `medium` and `high`, then compare cost per solved task.